Handing a complete session request from Terraform to an SDK takes one output. The Anthropic Terraform provider's GitHub repository, `anthropics/terraform-provider-anthropic`, shows the pattern in its `managed-agents/coding-agent` example, which builds the entire body that the SDK's session-creation method accepts. That output is named `session_request`, and this command displays it:

```bash
terraform output -raw session_request
```